After replacing an old bearer token in his configuration, Devendra, a contract platform engineer, could not work out how Terraform was supposed to notice the new value.

In the Anthropic Terraform provider's `anthropic_beta_vault_credential` resource, which manages a credential stored in a vault, arguments such as `token_wo` are write-only. Write-only arguments are never stored in Terraform state or shown in plan output, and setting one needs Terraform 1.11 or later. Terraform cannot see when a write-only value changes. To send a new value, Devendra also has to change the argument's `_wo_version` companion:

```terraform
auth = {
  static_bearer = {
    token_wo         = "bearer_exampletoken"
    token_wo_version = 2
    mcp_server_url   = "https://example-server.modelcontextprotocol.io/sse"
  }
}
```

He replaces the placeholder token with his new one and moves `token_wo_version` from 1 to 2 in the same edit.